**Service operator for Claude Managed Agents, platform by platform**

Claude Managed Agents, in beta on each cloud platform below, has an operator that varies with the platform you use it through:

| Platform | Operator of the service |
| --- | --- |
| Amazon Bedrock | AWS |
| Claude Platform on AWS | Anthropic |
| Claude Models on Google Cloud (Anthropic managed) | Anthropic |

Amazon Bedrock is the one platform of the three where Anthropic is not the operator.